**Where does plugin use inside claude.ai chat show up?**

*Some of our people use Cowork features right in chat now. Also, my colleague's org gets a field in the plugin report that I never see.*

That field is probably `chat_cowork_unified_metrics`. In the Claude API's beta Get Plugin Usage response (`GET /v1/organizations/analytics/plugins`), it reports plugin use recorded while members had Chat and Cowork unified turned on, meaning Cowork's features inside claude.ai chat. Where Chat and Cowork unified is not available, the field is left out of the response entirely, which would explain why you don't see it.

```json
"chat_cowork_unified_metrics": {
  "distinct_session_plugin_used_count": 0
}
```

In date-range mode (a request using `starting_date`), a count is null wherever it cannot be computed.